Access Transparency is the Claude Platform feature that reports human access to customer content by Anthropic personnel as `anthropic_access` events on the Compliance API Activity Feed. It does not cover Claude for Enterprise (claude.ai seats), and it does not cover Claude for Work. The consumer plans, namely Claude Free, Pro, Max and Ultra, are not eligible for it.